**Q: What's a sequential agent workflow, and what's the catch?**

As Anthropic describes it in its March 2026 article on agent workflow patterns, a sequential workflow runs tasks in a predetermined order. Agents at each stage process inputs, make decisions, make tool calls as needed, and pass results to the next stage, so outputs flow linearly through the system. The pattern solves tasks with dependencies, where step B needs step A's output. The catch is added latency, because each step waits for the previous one. In exchange, accuracy can improve, since each agent focuses on one specific subtask instead of trying to handle everything at once.